**One of my testers wants to link to my unpublished Linked billing app with no limit, or at least $200 a month. Any way to allow that?**

Not before the app is live. While a Linked billing app (Claude Platform OAuth, beta) is in testing, in review, or not approved, whoever links must set a monthly spend cap of $50 USD or less on the approval page. The cap limits what you can bill that customer each month.

The amount field opens at $50 USD, and the **Continue without a limit** option doesn't appear. Going through the Claude Console afterward doesn't get around it: the cap can't be removed there during these stages, and $50 USD is the most the customer can set.